**Why one request works differently in two Slack channels**

A request that reaches a company system from one Slack channel may fall short in another, while two people asking in the same channel get identical capability. The reason is that access follows what an organization admin has applied, whether to a single channel, a whole workspace, or all of Slack, and whether granted directly or via a bundle. What the admin applies this way are Claude Tag connectors, the links that let Claude's sessions reach the organization's own systems.